**`permission_prompt` and `idle_prompt`**

`permission_prompt` and `idle_prompt` are matchers for Claude Code Notification hooks, the hooks that run commands when Claude Code sends a notification. According to the claude-automation-recommender skill in the claude-code-setup plugin, `permission_prompt` triggers when Claude needs permission for a tool, and `idle_prompt` triggers when Claude has been waiting for input for 60+ seconds. The skill's example pairs the first with a sound and the second with a desktop notification:

```json
{
  "hooks": {
    "Notification": [
      {
        "matcher": "permission_prompt",
        "hooks": [
          {
            "type": "command",
            "command": "afplay /System/Library/Sounds/Ping.aiff"
          }
        ]
      },
      {
        "matcher": "idle_prompt",
        "hooks": [
          {
            "type": "command",
            "command": "osascript -e 'display notification \"Claude is waiting\" with title \"Claude Code\"'"
          }
        ]
      }
    ]
  }
}
```